**Is there a way to keep an eye on my repo's commit history while I'm chatting with Claude, so I don't have to keep flipping to another window?**

Branchline does this. It is a plugin listed in the Claude marketplace at claude.com/marketplace/plugins/branchline, and its purpose is to show your repository's Git history live beside the chat. According to the listing, that history appears as a branch graph with tags and HEAD, and the view updates by itself. The plugin is added through the "Add to Claude" link on its marketplace page, which opens in a new tab.